# Glossary: the pieces of a Claude web fetch response

Web fetch is a tool that retrieves webpages and PDFs for Claude. These terms follow the order in which a Messages API response with a single text-page fetch presents them.

**Opening text block.** The first entry of the example response's `content` array, where Claude announces the fetch: "I'll fetch the content from the article to analyze it."

**`server_tool_use`.** The second entry, which is the fetch request itself. Its `name` is `web_fetch`, and its `input` carries the `url`.

**`web_fetch_tool_result`.** The third entry. Its `tool_use_id` repeats the `id` of the `server_tool_use` block, which is how the two are paired.

**`web_fetch_result`.** The type of the result block's `content` when the fetch succeeds. It holds `url`, `retrieved_at` and another `content` field.

**`document`.** The type of that inner `content`. For a text page, it has a `title`, a `citations` setting and a `source`:

```json
"source": {
  "type": "text",
  "media_type": "text/plain",
  "data": "Full text content of the article..."
}
```

**Analysis text blocks.** The closing entries, containing Claude's answer. They carry citations when the tool definition enables them.

**`char_location`.** The type of a citation into a fetched text document, found in a text block's `citations` array. `document_index` and `document_title` say which document is meant, `start_char_index` and `end_char_index` mark the passage, and `cited_text` quotes it.

**`web_fetch_requests`.** The count of web fetches that the request made. It is outside `content`, in the `server_tool_use` object under `usage`. That object shares its name with the content block type above but is a separate thing.